Three product managers keep a running conversation in a Slack group direct message, and a developer on their team tries to give that conversation a Claude Tag Bundle. Her request comes back with HTTP 400. The beta Attach Bundle endpoint of the Claude API rejects it because a Slack group direct message takes no Bundle. The endpoint, `POST /v1/organizations/claude_tag/bundles/{bundle_id}/targets`, accepts two kinds of target: a Slack channel (`type: "slack_channel"`) and a Slack workspace (`type: "slack_workspace"`). To give the managers access to the Bundle, she can attach it to a Slack channel they use that is already set up, where it can be used in that channel only.